The `aws-external-anthropic:CallWithBearerToken` IAM action is the extra grant that API key authentication needs on Claude Platform on AWS. It adds to the usual permissions and replaces none of them. A principal using an API key must hold everything a SigV4-signing principal holds, and that includes the STS actions `sts:GetWebIdentityToken` and `sts:TagGetWebIdentityToken`. Give `CallWithBearerToken` to those principals that should be permitted to authenticate with a key.